**Q: I'm not technical at all. Surely Travis Bryant needed code or elaborate prompts to score Anthropic's accounts with Claude Cowork?**

He says he didn't: "None of the prompts were technical." Bryant, Anthropic's Head of US Mid-Market GTM (go-to-market), followed a repeating pattern when scoring his 4,000 accounts:

1. Tell Claude what dimensions to score on.
2. Run a test territory.
3. Check the output.
4. Adjust the weights.
5. Run the next territory.

The weight adjustments were made in plain English. His example refers to one scoring dimension by a short label: "I think D4 is probably weighted a little heavy; bring it down a bit".